While carrying out a warehouse analysis, Claude is expected by Anthropic to pin down the request before querying and to show its work, meaning filters, inclusions and exclusions, and data freshness. It should also make denominators clear, think about sample bias and tie findings to business impact. The last two expectations are an adversarial review of the SQL and a report that ends with provenance details. These seven items are the Analysis Best Practices Guide in Part 2 of the warehouse skill skeleton that Anthropic published on June 3, 2026.